**An ID that worked last week now returns "Group not found."**

Stored IDs can lose their meaning between runs of a Claude Compliance API integration. Someone may delete a group or a role, or an organization may be unlinked from its parent tree, leaving the record outside what your key can read. An ID that never existed fails the same way. The group endpoints then answer `Group not found.` and the role endpoints `Role not found.`, neither naming the ID, while the organization message quotes the `org_uuid`. All three are 404 responses of type `not_found_error` from the organization, role, and group endpoints.